**Q: Claude Code asks permission whenever it wants to look at my `.zshrc`. How do I pre-approve just that file?**

Add an allow rule, which is a permission entry that lets Claude Code do something without asking first. In your personal `~/.claude/settings.json`:

```json
{
  "permissions": {
    "allow": [
      "Read(~/.zshrc)"
    ]
  }
}
```

The rule `Read(~/.zshrc)` goes in the `allow` array under `permissions`, and it lets Claude Code read your `.zshrc` with no prompt. It pre-approves that one file read. Because `~/.claude/settings.json` applies to every project you open, the approval follows you from repository to repository, and any setting you haven't listed keeps its default.